**Session details at the gateway outside Auto mode**

The session details that an LLM gateway receives for Auto mode reviews also arrive from sessions that aren't in Auto mode. Since Claude Desktop 19.28495.1, a Claude tab session that asks the model provider behind the gateway for its safety review builds each of its requests with parts identical to those of an Auto mode request. Gateway administrators will see this from Claude tab sessions running in **Manual** mode, including scheduled task runs and chats with advanced file analysis on.